**My script lists Claude Tag Bundles fine with `read:claude_tag`. Shouldn't the same scope let it attach them?**

It doesn't. The Claude Tag API splits permissions in two: `read:claude_tag` is for reading, and `write:claude_tag` is for making changes. Listing or retrieving a Bundle (a named set of access for Claude in Slack) is a read. Attaching one to a channel or workspace, detaching it, or updating its instructions is a change, so the key needs `write:claude_tag`. The key in question is an Enterprise Admin API key, set in `ANTHROPIC_API_KEY`. A script that looks up a Bundle's ID and then attaches the Bundle needs both scopes. The API is in beta and available to Claude Enterprise organizations only.